`next_page`, a field in list responses from Claude Platform's Rate Limits API, holds a cursor whenever the `limit` query parameter has cut the list short. A cursor is a marker for where the listing stopped. Send it back as the `page` query parameter, keeping the same filters as the earlier request (such as `group_type`), and the API returns the following entries. Clients of either the organization or the workspace list endpoint should keep looping on `next_page` so that no entry is missed.